Checking Claude Code usage is still possible after a Claude Enterprise Primary Owner applies the HIPAA configuration to Claude Code (local mode), but not through Claude Code usage analytics, which becomes unavailable. Members can instead run reports in the terminal, and Anthropic's Business Associate Agreement (BAA) covers those. The three terminal usage reports are:

```
/usage
/stats
/insights
```